If 20 tools in a catalog match what Claude searched for, a default search on the Claude API still hands back no more than 5 of them. Claude can ask for a narrower or wider result, from a single tool up to 10,000, by supplying an integer in its search input. The field that changes the result count for the tool search tool, which discovers tools on demand, is named `limit`.